The MCP specification includes guidance on how a resource's URI, its address, should begin. It says to use something other than `https://`. There is one exception: an address may start with `https://` when an app could fetch the data straight from the web without going through the MCP server. An agenda that an MCP server pulls from a booking system can therefore take an address such as `agenda://spring-workshop`.